**The new bucket has data. Can the old one go?**

Not yet. Objects showing up in the replacement bucket tell you that some writes reach it, but your previous Amazon S3 bucket may still be receiving new Sealed Safety Data. Deleting that bucket, or revoking Anthropic's access to it, at this point risks losing new data. The cause is that changing customer-owned storage in Enterprise Frontier Safeguards, a beta feature, doesn't take effect right away.